**Event listener interfaces in the Zoom Meeting SDK**

Event listener interfaces in the Zoom Meeting SDK declare many pure virtual methods, which a derived C++ class is required to override. The Zoom plugin's Linux reference says to implement all of them, and empty bodies are acceptable. Leaving any out produces "invalid new-expression of abstract class type" errors at compile time. The complete interface definition is in the SDK header. Empty overrides in an `IAuthServiceEvent` listener look like this:

```cpp
void onLogout() override {}
void onZoomIdentityExpired() override {}
void onZoomAuthIdentityExpired() override {}
```